**Q: A family we advise holds assets through several accounts and entities. How does the Addepar connector let Claude show them as one picture?**

The Addepar MCP listing on the Claude marketplace credits Addepar's understanding of ownership. It says that, "Unlike tools that analyze accounts in isolation, Addepar understands the ownership structures and relationships connecting a client's complete portfolio." According to the listing, this is what allows Claude to provide a consolidated household view across accounts and entities, covering both public and private investments. For the family you describe, the claim is that Claude can look across those linked accounts and entities as one household instead of examining each account separately. The connector's tools include `get_ownership_graph`, `get_all_entities` and `search_entities`.